Humans handled all of the writing and research, while agents helped refine the animations and the ideas for exercises. That division of work between people and AI agents produced a Claude Academy course about moving teams from single-player to multiplayer AI. The course created by this human-agent team is "Building Effective Human Agent Teams (Beta)".